**Which model writes the emails when an Apollo user clicks to create a message?**

As described in Anthropic's customer story about Apollo, Claude 3.5 Haiku served as the sales engagement platform's AI Copywriter model. In that role it generated all of Apollo's AI-driven outbound messages, from personalized emails to follow-up sequences. When a user clicked to create a message, Claude 3.5 Haiku wrote copy tailored to three things about the prospect: their industry, their role and their interests. Apollo had selected the model after it won a blind test on accuracy, clarity, relevance and tone.